**How the email agent demo planned to build dashboards in chat**

Building custom visual components for the Claude Agent SDK email agent demo was laid out as five ordered phases. Core Infrastructure comes first, followed by the Component System, WebSocket Integration and the Frontend. A final Examples phase would deliver three worked cases (financial dashboard, package tracker, task board) together with documentation and tutorials. Every checkbox in all five phases is empty, and the plan carries no date. This roadmap belongs to the UI State and Components Specification, a design proposal for the email agent in `anthropics/claude-agent-sdk-demos`.